**Anthropic's education contact page is only for institutions, right? Nothing there for individual students?**

That's mistaken. Anthropic's education contact page, the education-plan page at https://claude.com/contact-sales/education-plan, invites visitors to contact the Education team about how Anthropic partners with academic institutions, but it also carries a part labeled "For students" with two options. A student can apply to be a Claude Campus Ambassador, or sign up to be a Student Builder. The wording differs between the two: the Claude Campus Ambassador role is offered as an application, while the Student Builder option is offered as a sign-up.